# Decision guide: `403` and `400` errors from the Amazon Bedrock Mantle endpoint

Claude Code connects to Mantle, an Amazon Bedrock endpoint, when `CLAUDE_CODE_USE_MANTLE` is set. If a request to Mantle fails, start with the status code and then answer one follow-up question.

## The status is `403`

Read the error text. Does it name an IAM action, meaning an AWS permission that your identity needs?

- **Yes, it names a `bedrock-mantle:` action.** Your IAM identity lacks that permission. Grant it the named action.
- **No action appears, and your credentials are valid.** The AWS account itself has not been given access to the model you asked for. Request access from your AWS account team.

## The status is `400` and the error names the model ID

Mantle does not serve that model. The follow-up question is whether a gateway sits between Claude Code and Mantle.

- **No gateway.** You have two options. Switch to a Mantle-format ID for a model that Mantle serves, or run Mantle alongside the Amazon Bedrock Invoke API so that IDs in other formats go to the Invoke API.
- **A gateway is in the path.** Ask the gateway's operator which model IDs to use.

## Summary

| Error | Condition | Action |
|---|---|---|
| `403` | Names a `bedrock-mantle:` action | Grant that action to your IAM identity |
| `403` | Names no action, credentials valid | Contact your AWS account team for model access |
| `400` naming the model ID | Direct connection | Use a Mantle-format ID, or add the Invoke API alongside Mantle |
| `400` naming the model ID | Through a gateway | Get the model IDs from the operator |